**Year 1 and 3-year vendor totals**

Two totals close the cost breakdown: what the vendor costs in Year 1 and what it costs over three years. Above them sit the license or subscription (priced per seat, flat or by usage), the one-time implementation, and support and maintenance, marked as included or as an add-on. This table belongs to the report template of `/vendor-review` in the Operations plugin of Anthropic's anthropics/knowledge-work-plugins repository. The total rows look like this:

```markdown
| **Total Year 1** | **$[X]** | |
| **Total 3-Year** | **$[X]** | |
```